Two shop managers will have assistant sessions open at once, and the engineer supporting them asks whether their connections share one record of what has been looked up. He also wants to know whether the tools look different when the agent is hosted. In merchant-mcp-server, the MCP server for the hosted merchant agent in Anthropic's anthropics/commerce-agents repository, tools are executed by `merchant_agent.executor`. Each connection gets one executor and therefore one provenance record, the record that reads add to and that staged writes depend on. As for the tools themselves, each is listed under the registry's description and input schema. The hosted agent on Managed Agents therefore sees the same tool contract as the repository's other two paths.